**When the invited email address belongs to an existing member (Claude API)**

An email address that already belongs to a user in the organization produces an error from the organization Invites resource of Anthropic's Claude API. The HTTP status is 400, and the message that comes with it names the user who holds the address. The error code for this case is `already_member`.